**What is "Claude for M365"? I keep seeing the name.**

Claude for M365 is a set of add-ins, powered by Claude, that run inside Microsoft 365 apps. An add-in is an extension that works within the host application, so you use Claude in the Microsoft app itself. Four apps are covered: Excel, PowerPoint, Word, and Outlook. Each add-in is named after its app: Claude for Excel, Claude for PowerPoint, Claude for Word, and Claude for Outlook. If your work happens in any of those four, Claude for M365 is the product that brings Claude into it.